An unanswered tool call at the end of the history blocks summarization: the Claude API rejects the request until that final `assistant` turn's tool results have been sent. A changed system prompt or tool list has a different cost, which falls on models with preserved thinking, where the thinking in kept turns is invalidated. An agent therefore finishes the pending tool exchange, then sends the history with its usual system prompt and tools plus the `compaction` parameter of on-demand compaction, a beta enabled by `compact-2026-09-04`.